**New here. To get Claude Fable 5.1 through a very long task, should my effort go into describing the method or into something else?**

Put it into a clear goal and into keeping the turn going. Claude Fable 5.1 can run very long tasks without much guidance on methodology, especially when the goal is clear. What it sometimes does on complex asynchronous work is end its turn early.

Two system prompt additions together mitigate that. The first tells the model not to ask about work that was already requested and to carry out the next steps it has stated. The second defines the user's request as the scope of the deliverable. Apply both. If you have to limit prompt length, use only the first, which keeps most of the effect.